Restricting a Claude Managed Agents agent to package registries and code hosts is a job for its environment, the isolated cloud container in which its tools run. Choose limited networking and allow package managers. Expect a side effect: web search and web fetch fall under the same restriction and come back empty without any `allowed_hosts`. In the beta Anthropic Terraform provider, the setting is written in the `config` argument of an `anthropic_beta_environment` resource:

```hcl
config = {
  cloud = {
    networking = {
      limited = {
        allow_package_managers = true
      }
    }
  }
}
```